One plant event can carry four different times. A maintenance record is stamped when the technician got round to entering it, perhaps hours afterward or the following morning. An ERP (enterprise resource planning) posting is in local time but reflects the transaction, not the event. An MES (manufacturing execution system) entry is usually local plant time tied to a shift instead of a clock. A historian's high-frequency samples are often in UTC and often zone-naive, meaning they carry no timezone. This comparison comes from the time-alignment reference of `root-cause-capa`, a skill in the Claude for Manufacturing plugin.